**Troubleshooting: Claude Security plugin scans on a third-party provider**

The Claude Security plugin for Claude Code runs on a paid plan, with Anthropic API access, or on a third-party provider such as Amazon Bedrock, Google Cloud's Agent Platform, or Microsoft Foundry. One of these is required for the dynamic workflows that orchestrate the scan's agents. The entries below cover questions that come up on the third-party route.

**You can't find where to give the plugin provider credentials.**
No such step exists for a scan in your session. The plugin makes no model calls of its own and needs no separate API key or provider setting.

**You want the scan to use another model.**
The agents that hunt for vulnerabilities, verify findings, and write and review patches follow the session's model. Run `/model` before you start the scan.

**Your account can't use a model version that part of the scan asks for.**
A few supporting steps ignore the session's model and use the `sonnet` alias, a short name that resolves to a specific model version. On a third-party provider it can resolve to a different version than it does on the Anthropic API. If your account has no access to that version, pin your model versions, and include `ANTHROPIC_DEFAULT_SONNET_MODEL` among the pins.

**A request ends with a refusal message.**
Automatic model fallback re-runs a request that a model's safeguards flag. On Amazon Bedrock, Google Cloud's Agent Platform, and Microsoft Foundry, the flagged request can end in a refusal instead. Which outcome you get depends on how your deployment is set up.